A courier company's dispatch assistant has two tools: a fast driver roster and a slow route optimizer. The roster database times out once, the exception crashes the program, and reopening the saved conversation returns an `unexpected tool_use_id` error.

In a loop for async tools on the Claude Messages API, a quick tool that fails or a slow tool that can't start should be answered with a `failed` result. The error should not end the loop. In Python, with `get_roster` as the application's own function:

```python
try:
    result = {"type": "tool_result", "tool_use_id": call.id, "content": get_roster()}
except Exception as error:
    result = {
        "type": "tool_result",
        "tool_use_id": call.id,
        "content": f"driver roster: {error}",
        "status": "failed",
    }
```

If the error escapes, the program loses Claude's response and any late results (final results of background calls) that it was about to send. The calls those results belong to stay `running`. Sending the conversation again can then return the `unexpected tool_use_id` error.